**Finance wants to know where our Claude Desktop usage lands for Claude Models on Google Cloud. I figured the Google Cloud project ID covers that. Is there anything else to set?**

There is a separate key for billing. For Claude Models on Google Cloud (Anthropic managed), Claude Desktop on 3P uses `inferenceAnthropicGoogleCloudWorkspaceId`, labeled "Claude workspace ID", to name the workspace that usage is billed to. It is a string, available since version 19.9903.0. You find the ID in the Claude Console under Settings > Workspaces. The project key, `inferenceAnthropicGoogleCloudProjectId`, names the Google Cloud project that is subscribed to the service. A workspace ID delivered by a bootstrap server by default needs the user's approval, unless machine-scoped device management set that server's address.